Windsurf built systems for parsing and understanding complex codebases through extensive work with large enterprises, and it brought a background in ML infrastructure to evaluating and implementing AI models. Anthropic's case study says these capabilities complement Claude's strengths and let Cascade, Windsurf's coding agent, work with production code. Anshul Ramachandran of Windsurf stated: "Success with AI in production environments starts with understanding complex codebases. Without that foundation, even the best AI models will fall short."